**The connector's log shows no label for a labeled file**

Suppose Claude reads a SharePoint document that should have been blocked, and the log of the local Microsoft 365 connector in Claude Desktop records no label for it. Microsoft reporting no label for an item is a known reason that Claude reads content despite the `sensitivityLabels` list of blocked labels. The next thing to verify is on the Microsoft Purview side: whether sensitivity labels are enabled for SharePoint and OneDrive files.